**Experienced with the SDK, new to self-hosting. How do I swap one of the built-in tools for my own implementation in a Claude Managed Agents worker?**

Go one level below `EnvironmentWorker`, which runs the built-in toolset by default. The steps for adding or replacing tools are:

1. Create the tool context: `AgentToolContext(workdir=, client=, session_id=)`.
2. Build tools from it with `beta_agent_toolset(env)` in Python or `betaAgentToolset(env)` in TypeScript, where `env` is that context.
3. Pass the resulting tools, with your additions or replacements, to the lower-level `tool_runner()`.

Order matters for one later change: upgrade the SDK that serves a custom tool before you set `auto` or `always_ask` on that tool. The `ant` CLI worker offers no route here, since its toolset is fixed.